**Isn't the inference managed policy on Claude Platform on AWS just for calling models? A colleague says a role holding it can read nearly all our data.**

Your colleague is right. `AnthropicInferenceAccess` carries the `Get*` and `List*` wildcards, and so do `AnthropicReadOnlyAccess` and `AnthropicLimitedAccess`. With any of those three attached, a principal can read every API resource on Claude Platform on AWS, with one exception: resources under Safety Cases.

If that is more than the role should see, drop the managed policy and write a custom IAM policy in its place. Name only the actions the principal needs, for example `aws-external-anthropic:CreateInference` and `aws-external-anthropic:GetModel`, and leave the wildcards out.